**Q: Is it Opus only through the AWS route, or are the other Claude families there too?**

Claude Platform on AWS carries three more families alongside Claude Opus: Claude Fable, Claude Sonnet and Claude Haiku. Together they add nine models.

- **Claude Fable:** versions 5.2, 5.1 and 5, called as `claude-fable-5-2`, `claude-fable-5-1` and `claude-fable-5`.
- **Claude Sonnet:** versions 5.6, 5.5, 5 and 4.6, called as `claude-sonnet-5-6`, `claude-sonnet-5-5`, `claude-sonnet-5` and `claude-sonnet-4-6`.
- **Claude Haiku:** versions 5.5 and 4.5, called as `claude-haiku-5-5` and `claude-haiku-4-5`.

Each string is the value for the `model` parameter of a request. They are the same IDs that the first-party Claude API uses, so nothing needs translating when you switch platforms.